Enterprise Data Controls and Enterprise Frontier Safeguards (EFS) answer different needs on Claude Platform. Enterprise Data Controls, which is in beta, allows an organization to turn off Anthropic Human Review, Anthropic's team review of automated safety findings, while staying on Anthropic-managed storage. Enterprise Frontier Safeguards allows an organization to bring its own storage and to do its own review.